Security teams that monitor events in a SIEM, short for security information and event management system, can have Security posture activities arrive there as well. The method is to read them on a schedule from the Compliance API Activity Feed on Claude Platform. Two conditions apply to the credential: it has to cover the organization in question, and it needs one of two scopes, `read:org_audit` or `read:compliance_activities`. That credential is a Compliance Access Key.